**I believe a subagent in auto mode now stops once it has reported back. Did Claude Code actually change that?**

Yes, that's accurate for Claude Code 2.1.285, which improved how subagents finish in auto mode. A subagent's run now ends as soon as it hands its report back to its caller. The earlier behavior it replaced was the subagent taking extra turns after the hand-off, turns that reached no one. The improvement is described specifically for subagents in auto mode.